**Before I register the Claude apps gateway with `private_key_jwt`, what does it actually send to our IdP's token endpoint? Will there be a `kid` header to look up?**

There is no `kid`. When `oidc.token_endpoint_auth_method` is `private_key_jwt`, the Claude apps gateway sends no secret at all. It presents a short-lived JWT, signed with RS256 using the private key of its client certificate. That happens when a developer signs in and again every time the gateway refreshes that developer's session.

The JWT points to the certificate through two thumbprint headers, `x5t` and `x5t#S256`. Your identity provider (IdP) therefore has to be able to locate the registered certificate by its thumbprint. This mode needs Claude Code v2.1.284 or later on the gateway server.